The running release's `.env` file holds the idle cleanup limit for self-hosted Claude Managed Agents on Docker Compose. To undo the rollback-time `CMA_SANDBOX_WORKSPACE_KEEP=0`, first copy the `/workspace` files that you want to keep. Then set the variable to the value that you recorded, or delete the line if you added it for the rollback. Wait for all sessions to stop running, because applying the change stops running sandboxes, and run this in that release's Compose directory. Leave cleanup off on 0.17.x or earlier or soon after a restore.

```bash
docker compose up --build -d
```